The `"modified"` value of a memory version's `operation` field covers more than host-side `memories.update` calls. In Claude Managed Agents, a memory store (public beta) attached to a session through `resources[]` is mounted into the container as a directory, and the agent writes to it with ordinary file tools. Such an agent-side write to the mount also produces a memory version, an immutable `memver_...` snapshot, and it is recorded as `"modified"`.